Claude Code settings files each give a hook, a user-defined action run at a point in Claude Code's lifecycle, a different scope:

- `~/.claude/settings.json` applies to all your projects and stays local to your machine.
- `.claude/settings.json` applies to a single project and can be committed to the repo for sharing.
- `.claude/settings.local.json` applies to a single project and isn't shareable; it is gitignored when Claude Code saves a setting to it.
- Managed policy settings apply organization-wide and are admin-controlled.